**Q: Changing `ANTHROPIC_WORKSPACE_ID` between `ant` commands should move me between workspaces under federation, shouldn't it? I don't use profiles.**

Not without a profile, because the `ant` CLI then leaves that variable out of the Workload Identity Federation exchange. Put the workspace in a federation profile, for example `<config_dir>/configs/staging-profile.json`:

```json
{
  "version": "1.0",
  "authentication": {
    "type": "oidc_federation",
    "federation_rule_id": "fdrl_...",
    "identity_token": {
      "source": "file",
      "path": "/var/run/secrets/anthropic.com/token"
    }
  },
  "organization_id": "<organization UUID>",
  "workspace_id": "wrkspc_..."
}
```

Then set `ANTHROPIC_PROFILE=staging-profile`. Keep in mind that the workspace is fixed when the token is minted. With the Anthropic SDK, the exchange scopes the token to the workspace named in `ANTHROPIC_WORKSPACE_ID`, and moving to another workspace takes a new exchange.